**Step 12 of Claude for Manufacturing onboarding: purpose and shape**

Claude for Manufacturing is a plugin in the GitHub repository `anthropics/claude-plugins-official`. It is published as a reference implementation that is not actively maintained. Its `onboarding` skill starts when a plant says "set us up", asks in Step 1 which systems the plant uses, and later hands back a gaps list of anything still missing.

Step 12, called Connector options, comes after the gaps list and runs once. It covers every system named in Step 1 apart from the four supported connectors, which are Microsoft 365, Oracle NetSuite, Infor M3 and Autodesk Fusion. The step reports what exists so that the plant can choose, and it never connects anything itself.

Each remaining system is checked in a fixed order of three rungs, and the check stops at the first rung that answers. The first rung is the plugin's registry of known systems. The second, used when the registry has no row, is a search for an MCP (Model Context Protocol) server published by the vendor. The third, used when there is no MCP, is the access tier that the registry gives for that kind of system.

The result is a single table with one row per named system and four columns: System, What exists, Route and Next step. Only three values are allowed in the Route column. `custom-connector` points to the plugin's skill of that name, export (already running) means that exports are already in place, and planned means the plant has said it is moving systems.

The step is deferrable, and saying "Later" ends it. Every system then stays on the gaps list marked "connector options not reviewed", and asking "what are our connector options" runs the step again on its own.